1 − WMAPE is the formula behind the accuracy percentages reported when Claude uses the TrueGradient Planning Analysis plugin to assess past forecasts. The same skill looks back over previous months at bias and error trend, and it addresses whether TrueGradient's forecast runs systematically too high or too low. This measurement work is handled by `truegradient-forecast-accuracy`.